**Running independent work in parallel in Claude Code**

When a job contains parts that don't depend on one another, those parts can run side by side while the user's main conversation stays on its topic. Claude Code achieves this by letting Claude delegate to subagents. The ability belongs to the product's default behavior, alongside auto mode for running commands without individual approval and automatic compaction for long sessions.